Nadia, a museum educator, asked Claude to write up how AI had helped with her exhibit guide. The draft reads smoothly, but it omits that the curator checked the dates, and it says only that she "made corrections."

She has reached the second step of drafting an AI diligence statement, the account of AI's role and the author's review. In this step the author checks that the first draft accurately describes the process and then refines it. Common refinements are adjusting the scope so that every task is captured, adding specific details about verification, and matching the norms and expectations of the field. Nadia's follow-up prompt adds the missing details:

```
This is close, but add that our curator also reviewed the dates before I
finalized the guide. And make my corrections more specific: they were
about artist attributions, not the dates.
```